Not every skill in Claude's Zoom plugin is offered as a public slash command. Some are kept for automatic routing, and the plugin's README says they "are no longer part of the public slash-command surface". The README groups them under the heading Internal Routing Skills, a list that includes `debug-zoom-integration`, `design-mcp-workflow`, `choose-zoom-approach`, `plan-zoom-integration` and `plan-zoom-product`.